The Mobile app restriction setting on Claude Team and Enterprise plans doesn't immediately end things that are already open. Voice calls continue until they end, for up to about an hour. Claude Code and Cowork screens can keep updating; most stop within an hour, but on some older app versions an open Claude Code session has no time limit. An open browser tab may keep showing what it has for a while. On older Claude for iOS versions, files and images already on screen may still open.